**Is Claude's Explore page only for companies on a business plan?**

No. Explore, the page in the Claude apps for finding shared artifacts (things people make by describing them to Claude), has two forms. Companies on the Team and Enterprise plans each get their own company Explore page, where employees find what coworkers have shared. Separately, there is a public Explore page that anyone can browse. The public page has a regional limit: as of Anthropic's announcement on December 9, 2026, it isn't available in the EU or UK.